Before running a commit, a developer may want a second look at what they changed. Typing "look at my working diff and tell me what looks risky" asks Anthropic's coding agent to go through the pending changes and point out the parts that seem risky. This pre-commit review is one of the everyday tasks Claude Code handles, and it needs only that plain-language request.